**List Telemetry Destination Workspaces includes archived workspaces**

The List Telemetry Destination Workspaces endpoint of the Claude API (beta, `GET /v1/organizations/telemetry_destinations/{destination_id}/workspaces`) returns the workspaces on a telemetry destination's workspace list, and archived workspaces are part of that result. The endpoint doesn't filter them out. A `workspace_id` in the response's `data` array can therefore refer to a workspace that has been archived.